**Q: With Claude's memory tool in C# I call an empty constructor and I'm done. Same deal for regex tool search?**

Tool search asks for one extra line. `ToolSearchToolRegex20251119`, the tool search class in the Claude API C# SDK, must have its `Type` property set explicitly, unlike the bare `new MemoryTool20250818()` you are used to. The value comes from `ToolSearchToolRegex20251119Type`, and the member repeats the class name:

```csharp
new ToolUnion(new ToolSearchToolRegex20251119
{
    Type = ToolSearchToolRegex20251119Type.ToolSearchToolRegex20251119
})
```

The repetition looks redundant, but keep it. The rest is familiar: the tool is wrapped in a `ToolUnion`, and the feature is non-beta, so the request goes through `client.Messages.*`.